**Avoiding the next charge on a paid Claude plan**

To keep from paying for another billing period of Claude, look up the next billing date and cancel with a margin of 24 hours or more before it. That margin is Anthropic's guidance for Pro, Max, and Ultra subscriptions. The cancellation has to follow the steps for the platform used at sign-up, whether that was the web or Claude Desktop, Claude for iOS, or Claude for Android.